During code review at a food bank, someone flags `min(x, 1279)` in the agent that lets Claude record pallet donations in a desktop program. The author had meant it to keep stray clicks on the screen.

Nudging a point into range clicks a spot Claude didn't choose. In the computer toolset (beta in the Python and TypeScript SDKs), points reach the driver unchanged, so the driver should test each one against the screenshot size before scaling, and refuse a bad one by raising `ToolError` (throwing it in TypeScript). Claude reads the message and can send a corrected call.

```python
from anthropic.tools import ToolError

SCREENSHOT_SIZE = (1280, 720)
DISPLAY_SIZE = (2560, 1440)

def to_display(coordinate: list[int]) -> tuple[int, int]:
    x, y = coordinate
    width, height = SCREENSHOT_SIZE
    if not (0 <= x < width and 0 <= y < height):
        raise ToolError(f"[{x}, {y}] is outside the {width}x{height} screenshot")
    return x * DISPLAY_SIZE[0] // width, y * DISPLAY_SIZE[1] // height
```

The upper bounds are strict, so `x = 1280` is refused.